Used to services that display a signing key after sign-up, Olga registers her callback with an MCP server and searches the response for one. She has it backwards.

In the MCP Events extension (SEP-3415, created 2026-10-05, status Final), the webhook signing secret is REQUIRED and is supplied by the client in `delivery.secret` on `events/subscribe`. The server never generates one. The secret therefore sits with the party that verifies deliveries, so Olga's receiver can check the first POST with no coordination after subscribing. A subscription pointed at an endpoint that did not originate the secret fails verification by construction.

The format is strict: servers MUST reject any value that is not `whsec_` followed by base64 decoding to 24 to 64 bytes. Client SDKs SHOULD generate the secret by default from a CSPRNG, a cryptographically secure random number generator.